**Decision guide: choosing a skill for a HubSpot pipeline question**

A question about pipeline numbers in HubSpot can concern the deals, the credit given to campaigns, or the underlying records. The HubSpot Skills - Automations.app plugin in the Claude marketplace includes a skill for each of these. The descriptions below follow the plugin's listing.

**When the question is about the deals themselves,** the matching skill is `hubspot-deals-and-forecast`. It analyzes HubSpot deal pipelines. Its analysis extends to stage aging (how long deals have stayed in a stage), win rates, forecast categories, and amount quality. A question about how often deals are won, or about deals that have sat in one stage for a long time, belongs here.

**When the question is about which campaign gets the credit,** the matching skill is `hubspot-campaign-attribution`. Attribution means assigning results to the campaigns behind them. This skill audits HubSpot campaign attribution, reviews both sourced and influenced reporting, and looks at credited pipeline or revenue.

**When the question is about whether the records are sound,** the matching skill is `hubspot-crm-data-quality`. It audits contacts, companies, and deal associations in HubSpot, as well as duplicate records, owners, and missing fields in the CRM (customer relationship management) system. A suspicion that one company was entered twice, or that fields were left empty, points to this skill.

Deals or pipeline figure in all three skills. The deals skill studies pipelines and forecasts, the attribution skill studies pipeline as something credited, and the data quality skill checks deal associations.